# One run of the Claude Code Action weekly maintenance workflow, in order

Claude Code Action is a GitHub action that runs Claude Code in a repository's workflows. Its solutions guide describes "Scheduled Repository Maintenance" for regular automated maintenance tasks. A run of the example, named `Weekly Maintenance`, proceeds through these stages.

**Sunday at midnight: the trigger.** The `schedule:` entry `cron: "0 0 * * 0"` starts the workflow every Sunday at midnight. Because `workflow_dispatch:` is also listed, someone can trigger a run manually.

**Job setup.** The job is granted four write permissions, and the repository is checked out at `fetch-depth: 0`.

```yaml
permissions:
  contents: write
  issues: write
  pull-requests: write
  id-token: write
steps:
  - uses: actions/checkout@v6
    with:
      fetch-depth: 0
```

**The action starts.** The `claude_args` input names the tools that are allowed:

```yaml
claude_args: |
  --allowedTools "Read,Bash(npm:*),Bash(gh issue:*),Bash(git:*)"
```

**The five tasks.** The example prompt gives Claude a numbered list:

1. Check for outdated dependencies in package.json.
2. Scan for security vulnerabilities using `npm audit`.
3. Review open issues older than 90 days.
4. Check for TODO comments in recent commits.
5. Verify that README.md examples still work.

**Reporting.** The prompt closes with two instructions. Claude is told to create a single issue that summarizes any findings. It is also told to comment on open PRs, but only under a condition: "If critical security issues are found, also comment on open PRs."

**The result.** The guide gives the expected output as a weekly maintenance report posted as a GitHub issue.